Every time Diego tweaks one step of his code migration job, the whole long script gets sent again. He keeps a copy in a scratch file and pastes it in after each small edit, which is slow and invites mistakes.

The TypeScript Agent SDK offers a shorter loop. When the `Workflow` tool accepts an invocation, it returns a `WorkflowOutput`, and the optional `scriptPath` field there is the path to the persisted workflow script for that run. Diego can open the file at that path, change the step, and pass the path back as `scriptPath` on the next `Workflow` invocation. The workflow then reruns without the script being resent.

After each rerun he should read the `error` field of the new output. An edit that breaks the script's syntax check still yields `status: "async_launched"`, with `error` set, and the run doesn't start.